# Diagnosing odd results while testing claude-for-msft-365-install

This guide pairs symptoms with the causes given in the `verify` skill of claude-for-msft-365-install, a plugin in Anthropic's `anthropics/financial-services` repository.

**A shell script exits 1 and prints nothing.** Look at the final argument. If it is a `--flag`, then `shift 2` fails under `set -e` and the script stops silently. Every flag needs the guard `[ $# -ge 2 ]`, and the skill asks testers to probe the parser for this.

**The test involves `shopt` or glob semantics.** Consider which shell is running. The Bash tool runs zsh, whereas the scripts declare `#!/usr/bin/env bash`. Move the bash-only test out of the inline command and into `bash <<'EOF' … EOF`.

**A clear reports "already clear".** A past bug produced that message through a case-sensitive glob and sent admins to a folder-wide wipe. Mixed upper and lowercase in the test data caught it. The skill's seeding rule is at least two IDs across two apps in mixed case, and the spread across apps likewise caught a real bug, a cross-app blast radius.

**An exported IndexedDB file gives `no such collation sequence: IDBKEY`.** `PRAGMA integrity_check` and `SELECT count(*)` fail this way because of WebKit's custom collation. The skill says this is not corruption and notes that the original file fails too. Run `SELECT sum(length(value)) FROM Records;` on the original and on the export to verify completeness.

**A `.ps1` file will not parse on Windows.** Check for non-ASCII characters. Windows PowerShell 5.1 treats a BOM-less `.ps1` as ANSI, and an em dash then decodes to mojibake that includes `"`, terminating a string. This defect shipped in `clear-addin-cache.ps1`, unnoticed by any macOS check. `scripts/check.py` enforces pure ASCII in these files.